Improving financial planning involves recording, for each period, the forecast, the actual, the variance and an accuracy score. The score is one minus the absolute gap between actual and forecast divided by the absolute actual: `1 - |Actual - Forecast| / |Actual|`. Averaging the error ratio `|Actual - Forecast| / |Actual|` across periods gives the Mean Absolute Percentage Error, or MAPE. Both formulas, and the recommendation to track accuracy over time, come from the variance-analysis skill in the finance plugin of Anthropic's knowledge-work-plugins repository.